Each patron who opens a public library's reading-recommendation tool gets a fresh agent session with the same catalog export attached. Its PHP developer sees a different file identifier in every session and starts drafting a cleanup job, fearing that the catalog is eating storage many times over.

Those identifiers are expected in Claude Managed Agents (beta, header `managed-agents-2026-04-01`). Mounting a file uploaded through the Files API creates a new `file_id` that references the instance of the file in that session. The PHP SDK spells the field `fileID`; Java uses `fileId`, and C# and Go use `FileID`.

These session copies do not count against Files API storage limits. The developer can upload the catalog once and reference that upload's ID in the `resources` array of every new session, with no cleanup job needed to protect the storage allowance from the copies.